Making text safe to share, or to have processed by AI, is the stated purpose behind one Claude marketplace plugin. Its approach is to take out patient identifiers and personal data and leave labelled tokens, placeholder values that carry a label, where they stood. The plugin is Redacta, and the assurance that the tokenised text can be safely shared or processed comes from its marketplace listing.